**Seeing refusal handling in use, sample and result included**

A sample paired with its result shows how refusal handling behaves in practice, and Claude Platform offers this for four situations. One concerns resending a refused request to a different model, and another concerns streamed output with server-side fallback. A third deals with recovery after the API rejects the credit token on a fallback credit retry, while the fourth addresses refused requests in a batch. Collectively these are Claude Platform's refusals and fallback examples.